**Could someone sketch the `url` checks for `navigate` in Claude's browser use tool, in the right order? Python preferred.**

Handle the history keywords first, default a missing scheme to `https://` second, and only then parse and refuse anything that isn't `http` or `https`:

```python
from urllib.parse import urlsplit

def check_url(url):
    url = url.strip()
    if url in ("back", "forward", "reload"):
        return url
    if not urlsplit(url).scheme:
        url = "https://" + url
    scheme = urlsplit(url).scheme
    if scheme not in ("http", "https"):
        raise ValueError(f"Refused URL scheme: {scheme}")
    return url
```

Catch the exception and send it back to Claude as an error result, a `tool_result` with `is_error: true`. Read the scheme with a URL parser, as this function does, rather than comparing a string prefix.